Beatriz is wiring Claude Code into a nightly pipeline job. Nobody is present at 3 a.m. to complete a sign-in, so the job needs a credential that lasts and that a script can use.

Claude Code's `claude setup-token` command generates a long-lived OAuth token intended for CI and scripts. She runs it in her terminal:

```bash
claude setup-token
```

The detail to watch is where the token ends up. Claude Code prints it to the terminal and does not save it. Beatriz therefore has to copy the value from the output herself and put it wherever her pipeline keeps its credentials. If she clears the terminal first and goes looking for a stored copy written by the command, she won't find one.